**Q: Before committing, can I compare offers for a specific SKU and quantity through the Archera connector? I think it supports that.**

It does. Archera's listing in the Claude marketplace says the connector lets you compare commitment offers for a given SKU and quantity. Two kinds of search come with that: you can search your live resource inventory, and you can search the catalog of purchasable SKUs. The Archera connector links Claude to your AWS, Azure and Google Cloud commitment portfolio, so these searches and comparisons are requested in plain language. Its listed tools include `catalog_sku_offer_comparison`, `catalog_sku_details` and `catalog_sku_attributes`.